A firm whose team analyzes deals its own way, uses particular data providers, or follows house terminology, processes, and formatting standards can bring all of that into Cowork without writing code or setting up infrastructure. The work is file editing: workflow instructions are adjusted, MCP (Model Context Protocol) connectors are swapped or added, and skill files receive the firm's conventions. This is possible because the financial services plugins are Markdown and JSON files meant as starting points.